Arjun's Claude Code mod asks Claude to review nightly test failures. One morning he stopped a turn just as the mod sent its request. He typed a new message later and expected the request to show up, but it never did.

Claude Code does not queue or repeat a refused or dropped mod call, and after an interruption calls stay refused until the user's next input. The mod has to make the call again itself, and the place for that is a `turn.complete` hook.

One retry may not be enough. The `turn.complete` event can fire before the user has sent any input, both for the interrupted turn itself and for a subagent's turn, and a call made then is refused again. Arjun's mod must hold on to the arguments for a later `turn.complete`. Apart from `$.prompt.submit` and `$.command.run`, this handling needs Claude Code v2.1.304 or later.